# Four wrong beliefs about stopping work in a Managed Agents async tools session

These apply to Claude Managed Agents sessions created with async tools, where the agent starts scripts that make tool calls and continues while those calls are open.

**"A call stays open until I answer it."** The server closes a script's open calls when it ends the script, for example when the agent ends it or at a `user.interrupt`, which ends all scripts on the threads it reaches. Removing a tool from the primary thread's agent also closes a call waiting on that tool, although that script continues. The server records an error result and ignores your late answer. For a custom tool, that result is a `user.custom_tool_result` you never sent.

**"A closed call can't do anything."** Closing the call doesn't halt your code, so look for an existing result before every irreversible step. A self-hosted worker can still execute a closed call.

**"I see a call before I see its result."** For a subagent's call, a copy of the error result usually reaches the primary thread's stream, at times ahead of the call's own event. Skip any call that already has a result or whose thread has terminated.

**"When the agent stops, its scripts stop."** A refusal or an error can halt the agent and leave scripts open. Runtime accrues while they work, and can accrue while the server has them paused over a lot of unread output. A `user.interrupt` ends them. Read `session.error` events, and test whether `stop_details.type` is `refusal` on each idle, `requires_action` included. Refusals are reported only on an idle, which might never arrive, so a silent `running` session may need a `user.message` or a `user.interrupt`.